**I installed Claude Code with WinGet, but `claude` isn't found. Did the install fail?**

*I typed it in the same window right after the install finished. Should I reinstall?*

Try a new terminal window before reinstalling. The session you installed from keeps its old `PATH`, the list of folders your shell searches for commands, so it may not see `claude` yet. The same applies after installing Claude Code with Homebrew on macOS.

In the fresh window, run:

```bash
claude --version
```

A working install prints a version number followed by the product name, for example `2.1.211 (Claude Code)`. Seeing a line like that confirms the Homebrew or WinGet install succeeded.